**Q: I planned to write my own checks to tell users why fast mode is unavailable in my TypeScript Agent SDK app. Is there a shortcut? And does no reason mean the request ran fast?**

The shortcut is `fast_mode_disabled_reason` on `SDKResultMessage`, available with Claude Code v2.1.219 or later. Its value is a code naming the check that blocked fast mode, for example `preference` when the organization has disabled it. Map the code to a message in your UI instead of working out availability again.

On the second question, no. The field is absent when nothing blocks fast mode, yet a request may still run at standard speed. It is also absent during the cooldown after a fast mode rate limit, when `fast_mode_state` is `"cooldown"`.